The repository picker on claude.ai/code is one place to connect your GitHub Enterprise account to Claude: open it and select the connect option for your GitHub Enterprise Server (GHES) instance. Owners have a second path in the GitHub section of **Organization settings > Git providers**. There they click **Connect** or **Add organization**, select the GHES hostname in the **GitHub instance** dropdown, and click **Connect**. GHES support in Claude Code is available for Team and Enterprise plans.